A Claude user who wants to teach Claude a repeatable procedure does not need a paid subscription, since the Free plan is covered along with Pro, Max, Ultra, Team, and Enterprise. The prerequisite to check is code execution, which has to be turned on. The feature in question is skills: packaged folders of instructions, scripts, and resources that Claude loads dynamically.